**Same goal, different route: five features that change shape on `bedrock-runtime`**

Amazon Bedrock serves Claude on its `bedrock-runtime` endpoint through two AWS APIs, InvokeModel and Converse. A yes-or-no feature list describes this endpoint poorly, because several capabilities are reachable only by a particular route or only on particular models.

Two request fields have to be replaced. The top-level `cache_control` field, which turns on automatic prompt caching, is unsupported. Prompt caching itself is available, so the developer sets explicit cache breakpoints. The `fallbacks` parameter, which requests server-side fallback, is also unsupported, and its replacement is the client-side fallback pattern.

One capability moves to a different API and a different library. Counting tokens is done by calling Amazon Bedrock's `CountTokens` API from an AWS SDK, and it covers select models only. A service that uses an Anthropic SDK for messages therefore brings in an AWS SDK for counting.

One value belongs in a specific part of the request. With user profiles, the ID travels in the request body and never in a header. The feature is limited to models that accept a user profile ID.

The last group consists of betas tied to InvokeModel. Compaction on demand, which summarizes a conversation, is in beta on supported models and must be called through InvokeModel, not Converse. Resumable Messages is likewise in beta and offered through InvokeModel. That API reads beta names from the `anthropic_beta` array in the request body rather than from a header. Anthropic's SDKs and the `ant` CLI call InvokeModel on this endpoint.